**Where to practice both sides of MCP**

A learner who wants hands-on experience with the client side and the server side of the Model Context Protocol (MCP) can get it by building a chatbot that runs on the command line and talks about a set of documents. Building it shows how the two sides cooperate. This chatbot is the MCP project of "Claude with Amazon Bedrock", a Claude Academy course.